**Q: What do the bracketed labels after citations in an `/oss-review` memo mean, and can I delete them to tidy it up?**

A: They show where each citation came from, and the `/oss-review` skill in Anthropic's claude-for-legal ip-legal plugin says never to strip or collapse them. Citations retrieved from a connector are tagged `[OSI]`, `[SPDX]`, `[FSF]`, `[SFC/SFLC]`, `[Westlaw]` or the MCP tool name. Web-search citations carry `[web search — verify]`, and those recalled from training data carry `[model knowledge — verify]`. License text read directly from the repo is marked `[user provided]`. The tags apply to license texts, court decisions interpreting a license, and steward guidance. Citations tagged `verify` carry higher fabrication risk.